Halfway through building a rollout tool, a developer at a staffing agency can see what each recruiting team's Claude loads in Slack but has no way to look up the ID of the agency's own interview-notes add-on. His key carries only the scopes named for Claude Tag.

Managing the plugins of a Claude Tag Bundle (the object that loads plugins into Claude's Slack sessions) uses an Enterprise Admin API key, and three scopes cover three steps. `read:claude_tag` reads a Bundle's plugins. `write:claude_tag` changes them. `read:plugins` finds the organization's plugin IDs, and that is the one he is missing.

Since `write:claude_tag` by itself is enough to add a plugin, and so add code to sessions, the agency should limit who holds a key with it. The Claude Tag API is in beta and open only to Claude Enterprise organizations.